**Q: What's the measurement sequence after applying a preserved-thinking fix?**

For Claude API models such as Claude Fable 5.1, where history edits invalidate later `thinking` blocks, measure in this order:

1. Run the pair diff, `prefix_diff.py`, on the first-break pair (the requests where a conversation first breaks).
2. When that pair shows no remaining edits, re-run the replay probe on the same slice of test conversations. Compare two results with the previous kept state: the share of conversations that break, and the turn of the first break.
3. Re-run your quality eval if you have one and the change is of a kind that affects behavior.

The probe waits for a clean pair because leftover edits hold the drop count steady.